In the middle of a debugging session, an on-call engineer named Mateo notices that Claude Code can't reach the issue tracker he hooked up earlier. His first impulse is to quit and lose his place in the conversation.

He can diagnose it where he is. When an MCP (Model Context Protocol) server doesn't connect, Claude Code offers two ways to see its status. Inside a session, `/mcp` opens a panel of servers. From the shell, this command lists them:

```bash
claude mcp list
```

The status he finds, such as `! Needs authentication` or `Failed to connect`, tells him which problem to chase. The `/mcp` panel suits Mateo best because it does more than report: he can reconnect the server or authenticate to it from there without leaving the session.